Priya runs IT for a logistics firm whose teams already exist in Okta. She is retyping each team name into Claude by hand so that she can give different departments different features.

On a Claude Enterprise plan, an organization that uses SCIM directory sync can skip that work and sync groups from its identity provider, such as Okta or Entra ID. Groups are then assigned to custom roles, which control the features members can reach under role-based access control (RBAC). SCIM directory sync must be configured first, and synced groups can be used alongside manually created ones.

Priya should check her provisioning mode before relying on this. If the organization uses Invite only or JIT provisioning, SCIM-synced groups aren't supported for RBAC. In those modes she creates each group manually in Organization settings > Groups with "Add group."